**How can I tell whether I built the AWS side of Enterprise Frontier Safeguards storage correctly, before any workspace depends on it?**

Click **Test setup** in the Claude Console's **Connect storage** dialog. Anthropic then checks three things for Sealed Safety Data: your Amazon S3 bucket, its key, and the roles that give Anthropic access. The result lists anything you need to fix.

This test comes before workspace selection in the beta of Enterprise Frontier Safeguards (EFS) customer-owned storage, the feature that keeps a workspace's Sealed Safety Data in your own cloud account. After the bucket passes, you select it for each workspace that should use it.

One limit matters if you created the IAM roles with your own tooling: **Test setup** doesn't read any role's permissions or trust policy, so compare those with the CloudFormation template yourself.